A Bundle target (its ID starts with `btgt_`) is not duplicated when you attach the same Bundle twice through the Claude Tag API: the repeat returns `200` with the existing target. Apart from creating a Bundle, any repeated change leaves the resource as the first request left it. A repeated credential returns `409` with `credential_already_exists`, a repeated domain entry returns `409` with `domain_already_exists`, and neither adds a duplicate. This API is in beta for Claude Enterprise organizations only.